**Finding the spend figure at the moment a session pauses**

A client that needs to know what a Claude Managed Agents session had consumed when it hit its spend cap can look at the event directly preceding the session's idle event. In the Managed Agents beta, that ordering holds for every transition to idle and does not depend on why the session stopped. For a capped session, the `session.status_idle` event carrying `budget_reached` always has a usage snapshot just ahead of it. That snapshot, with cumulative usage and list cost, is the `session.usage` event.